**So at ABC Legal, even a small tweak to an agent's prompt has to go through a pull request?**

Yes. At ABC Legal, nothing about a Claude Managed Agent changes except through a pull request that someone approves. A pull request is a proposed change to files in a repository, reviewed before it is merged. This works because each agent's prompt, tool list, schedule, credentials and memory are all stored in configuration files in a git repository alongside the company's software. Routing every change through approval gives each agent version history, code review, rollback and an audit trail.